Session creation, `client.beta.sessions.create` in the Python SDK, is where both GitHub credentials enter a Claude Managed Agents setup. The agent definition carries neither. The GitHub MCP OAuth credential lives in a vault, which is listed in `vault_ids`. The repo clone token goes in the `authorization_token` field of the repository resource, and it does not authenticate the MCP server.

```python
import os

session = client.beta.sessions.create(
    agent=agent.id,
    environment_id=env_id,
    vault_ids=[vault_id],  # GitHub MCP OAuth credential
    resources=[{
        "type": "github_repository",
        "url": "https://github.com/owner/repo",
        "authorization_token": os.environ["GITHUB_TOKEN"],  # clone token
    }],
)
```